**Worked example: which lines of a pull request count as Claude Code's**

A company on the Claude for Teams plan has enabled contribution metrics, a public beta feature of the Claude Code analytics dashboard. The feature is available on Teams and Enterprise plans for repositories hosted on github.com, and it is unavailable to organizations with Zero Data Retention or customer-managed encryption keys. PR attribution is the step that finds code written with Claude Code. It analyzes pull requests merged into any branch and matches each PR's added lines against Claude Code sessions that edited the same files.

Suppose a PR that changes `billing.py` merges into a release branch on June 22. The target branch doesn't matter, so the PR is analyzed.

*First, the time window.* Only sessions from 21 days before the merge date to 2 days after it count toward the PR, which here means June 1 through June 24. A session that edited `billing.py` on June 10 is eligible, and so is one from June 23. A session from May 15 is too early and is ignored.

*Second, normalization.* On June 10, Claude Code wrote this line:

```python
currency = 'usd'
```

The merged PR contains this version:

```python
currency  =  "USD"
```

The two still match, because differences limited to extra whitespace, quote style or letter case are normalized away.

*Third, rewritten code.* A developer took another line from the same session and reworked about half of it. Any line that developers rewrote by more than 20% isn't attributed to Claude Code, so this one drops out even though it began in an eligible session.